Someone who already knows which feature of their Claude app needs a number can say so up front when starting the eval interview. That interview normally opens by asking what the user wants to measure, since one app may contain a classifier, a summarizer and an agent loop that each need different inputs and grading. Text typed after the `claude-api` skill's `/claude-api build-eval` command is taken as the reply to that opening question.

```
/claude-api build-eval the ticket classifier
```